`next_page` is the cursor in a response from Claude Platform's Usage and Cost Analytics API (beta). While `has_more` is true, a curl caller sends the same request again, parameters unchanged, with the cursor added as `page`:

```bash
curl --globoff \
  "https://api.anthropic.com/v1/organizations/analytics/usage?starting_at=$START&group_by[]=model&page=$NEXT_PAGE" \
  -H "x-api-key: $ANTHROPIC_API_KEY" \
  -H "anthropic-beta: analytics-usage-cost-2026-08-24"
```

The cursor expires when the data refreshes, and the API then answers with HTTP 410. SDK iterators can hit this status too. The fix is to begin again at the first page.